How an administrator manages the Claude Desktop on 3P configuration decides how a new connector gets deployed to users. Someone who distributes settings through MDM or a bootstrap server writes an entry in the `managedMcpServers` key. Someone working in the in-app configuration window clicks **Add server** in **Connectors**. In the Enterprise Admin Console, the route is **Organization settings**, then the **Connectors** page under **Desktop 3P**, then **Add > Blank** under **Managed MCP servers**. Each route creates an entry for a managed MCP server.